# Questions and Answers on Polishing an MCP App Widget

These answers draw on the messaging reference of the `build-mcp-app` skill in Anthropic's `mcp-server-dev` plugin. A widget is an interactive interface in a chat iframe, `app` is its `App` instance from `@modelcontextprotocol/ext-apps`, and `ctx` is the host context, the object in which the host describes its state.

**What can the widget show before the tool result exists?**
A skeleton. `app.ontoolinputpartial` fires while Claude is still streaming the tool's arguments, which is the moment to draw one. Should the call be aborted, `app.ontoolcancelled` fires and the skeleton is removed there.

**How does a results list know which term to highlight?**
Through `app.ontoolinput = ({ arguments }) => {...}`, which receives the arguments Claude passed to the tool.

**Can Claude be told what the user is viewing without a chat message?**
Yes. `app.updateModelContext({ content })` updates Claude's context silently, whereas `app.sendMessage` posts a visible message.

```js
app.updateModelContext({
  content: [{ type: "text", text: "Currently viewing: orders from last 30 days" }],
});
```

**How should the layout adapt to the device?**
Size the render from `containerDimensions.{maxHeight,width}` and avoid hard-coded pixels. Use `deviceCapabilities.touch` to turn hover-only affordances into taps with `pointerdown`, and pad with `safeAreaInsets` for notches or the composer overlay.

**What is the recommended approach to dark mode?**
Toggle a `.dark` class on the document root from `ctx.theme` inside `onhostcontextchanged`, and apply the theme once more after `connect()`. Colors belong in CSS custom properties with a `:root.dark {}` override block, and `color-scheme: light | dark` brings native form controls along.